**Is there a Claude plugin that can blow up a picture so it's big enough to print or use as a 4K wallpaper?**

Yes. The Claude marketplace lists a plugin called Image Upscaler that does this job. Upscaling means producing a larger, higher-resolution version of an existing picture, and the listing says Image Upscaler will enlarge, enhance and sharpen an image to 2x or 4x. The uses it names are print, wallpapers and 4K screens. One condition matters before you add it: the listing describes the plugin as working on an image from your MegaScenes library, so that library is where the picture comes from. The listing page has an "Add to Claude" link for the plugin.